**Q: I assumed my agent's `while True` loop should just call the API again until it sees `end_turn`. Is that how the cookbook's PTC agent does it?**

No. In the Claude Cookbook's programmatic tool calling (PTC) tutorial of November 24, 2025, where Claude's code calls tools from the code execution environment, the loop continues only after `"tool_use"` and returns the answer on `"end_turn"`. Any other `stop_reason` counts as unexpected: the agent prints it and returns instead of looping again. The Python code (beta Messages API, `advanced-tool-use-2025-11-20`) picks the returned text this way:

```python
print(f"\nUnexpected stop reason: {response.stop_reason}")
final_response = next(
    (block.text for block in response.content if isinstance(block, BetaTextBlock)),
    f"Stopped with reason: {response.stop_reason}",
)
```

The caller gets the first text block's text, or the fallback string naming the stop reason when the response has no text block.